**Lumonic plugin for Claude: names of the reporting and team tools?**

The reporting tools are `reporting_entity_status`, `reporting_period_summary`, and `reporting_reminder_targets`. The team tools are `users_list_cluster_team` and `users_list_entity_team`, so look for the `users_` prefix rather than a `team_` one. Lumonic is a plugin in the Claude marketplace that connects Claude to permission-aware portfolio monitoring and reporting data, and its listing includes summarizing reporting status and identifying missing submissions among the plugin's uses. Claude's reach through the plugin is bounded by the person signed in: it can only access the Lumonic workspaces and data available to the authenticated user.